**Q: I administer Claude Code for our company. Can I fix the effort level so it's the same across the organization?**

Yes, as of Claude Code 2.1.340. That release added a setting named `lockedEffortLevel` to managed settings, which are the settings that admins apply to their organization. Its purpose, in the words of the Claude Code changelog, is "so admins can lock the effort level for their organization." The key goes in managed settings, and the release to look for is 2.1.340, where it first appeared.